At the end of every lecture, hundreds of students upload notes to a flashcard maker within the same few minutes. Some of its calls to Claude in Microsoft Foundry fail with `429 Too Many Requests`. The developer added a loop that resends a failed call immediately, and students still see blank decks.

A `429 Too Many Requests` response from Claude in Microsoft Foundry means that the application has exceeded its rate limit. The application should handle it with retry logic that uses exponential backoff. With backoff, the code waits before resending and multiplies the wait after each further failure, for instance by doubling it.

The app computes these waits itself, because Foundry responses do not include Anthropic's standard rate limit headers such as `anthropic-ratelimit-tokens-reset`. If the after-lecture peaks keep hitting the limit, the developer can request an increase through the Azure portal or Azure support.